A technical writer documenting a triage process needs the exact syntax for reading an issue with its discussion and for running a search with a capped number of results. He finds it in the notes of the dedupe command, `.claude/commands/dedupe.md`, in the anthropics/claude-code repository. That command tells Claude to reach GitHub through the script `./scripts/gh.sh` and gives four examples:

```
./scripts/gh.sh issue view 123
./scripts/gh.sh issue view 123 --comments
./scripts/gh.sh issue list --state open --limit 20
./scripts/gh.sh search issues "query" --limit 10
```

The first line views an issue, and adding `--comments` views it with its comments. The third line lists issues, here with `--state open` and `--limit 20`. The fourth searches for issues, with `"query"` standing in for the search terms and `--limit 10` attached. For his two needs, the writer copies the second and fourth lines.